**Confirming that Claude Code goes through your Google Cloud project**

Two checks verify a connection between Claude Code and Claude Models on Google Cloud (Anthropic managed). The later one is a brief prompt, for instance `Hello, Claude`, whose answer shows the credentials and IAM role are working. The earlier one is about routing: look for `on Google Cloud` in the `API provider` line, then match the `GCP project` and `Workspace ID` lines against your own IDs. Those three lines appear when you start `claude` and run `/status`.